**Q: My gateway compares `aud` to our URL as a string, and Claude Tag's federated tokens never match. What does that claim contain?**

In Claude Tag federated agent access, the `aud` (audience) claim of a token sent to a gateway is a JSON array with one element, not a plain string. The element is your gateway address exactly as the console stored it: `https://` plus the lowercase host, with no path and no trailing slash. For a gateway at gateway.example.com, the claim looks like this:

```json
"aud": ["https://gateway.example.com"]
```

Set the expected value through your token library's audience option instead of comparing the raw claim to a string. A wrong audience value makes the gateway reject every token Claude sends.